**Q: When something blows up in my remote MCP server, it sends back a 500 with an HTML error page. That's fine, right? A failure is a failure.**

That would fail the deployment checklist in the `build-mcp-server` skill of Anthropic's `mcp-server-dev` plugin. For remote streamable-HTTP MCP servers, the checklist item reads: "Errors return structured MCP errors, not HTTP 500s with HTML bodies". The form of the failure counts, so the server should report problems as structured MCP errors in place of the HTML page. The same checklist does name one HTTP status for a specific case: the server should honor the `MCP-Protocol-Version` header and return 400 for unsupported versions.